**Q: I'm new to Claude Code and keep hearing about "chaining" skills for verification. What does that mean, and what's left for me to do?**

In a chained verification loop, one skill calls another at its end, so several verified handoffs run end-to-end. A skill is a markdown file of instructions for Claude, and a verification loop is a cycle in which Claude checks its work and attempts to fix what fails. Delba de Oliveira of the Claude Code team wrote on July 22, 2026 that such a chain runs the whole dev cycle on its own, and the developer only steps in when something escalates back to them. She also warns that chained loops can increase token spend, so test them before deploying them broadly.